**Code review: parsing agent session resource activities**

A pull request adds a plain Python parser for two activity types from the Claude API feed `GET /v1/compliance/activities`. The type `platform_agent_session_resource_added` means that a resource was attached to an agent session, and `platform_agent_session_resource_deleted` means that an attached resource was removed.

```python
def to_row(a):
    return {
        "resource": a["resource_id"],
        "org": a["organization_id"].lower(),
        "workspace": a["workspace_id"],
        "when": a["created_at"],
    }
```

**Comment 1.** The row drops `session_id`. Both activities carry `resource_id` (for example "resource_01HX...") and `session_id` (for example "session_01HX..."). On an added activity, `session_id` is the session that received the resource. On a deleted activity, it is the session that the resource belonged to.

**Comment 2.** `organization_id` and `organization_uuid` are optional and nullable, so `.lower()` can fail on a null value and the lookup can fail on an absent key.

**Comment 3.** `workspace_id` has the same two failure cases: it may be missing, and it may be null.

**Comment 4.** `created_at` and `id` are optional strings and need `.get()`.

**Comment 5.** `actor` is required and worth keeping. It can be an `APIActor`, a `UserActor`, an `UnauthenticatedUserActor` or one of nine more kinds, so the parser should not assume one shape.

The revised version indexes required fields directly and reads optional ones safely:

```python
def to_row(a):
    return {
        "resource": a["resource_id"],
        "session": a["session_id"],
        "actor": a["actor"],
        "id": a.get("id"),
        "org": a.get("organization_id"),
        "org_uuid": a.get("organization_uuid"),
        "workspace": a.get("workspace_id"),
        "when": a.get("created_at"),
    }
```